Bond relative value, FX carry, equity research, swap curves, option volatility, fixed income portfolios, macro and rates, and bond futures basis each get their own slash command, paired with a skill that supplies deep domain knowledge. In that order, the eight commands are `/analyze-bond-rv`, `/analyze-fx-carry`, `/research-equity`, `/analyze-swap-curve`, `/analyze-option-vol`, `/review-fi-portfolio`, `/macro-rates` and `/analyze-bond-basis`. Together they form the command set of the LSEG Financial Analytics Plugin, a partner-built plugin in the anthropics/financial-services GitHub repository.